A Managed Agents scheduled deployment supports pausing. It is one of the Claude API resources that `ant apply` (CLI version 1.30.0 or later) can create and update from a file in a repository, and it is configured through deployment fields. Pausing is distinct from what the `--prune` flag of `ant apply` does, which is to remove resources that appear in `claude-lock.json` but are no longer declared in any file.